**Port 4000 and two routes**

Port 4000 is where the Zoom plugin's sample Team Chat bot (anthropics/knowledge-work-plugins) listens unless the `PORT` environment variable is set. Two routes are served there: `GET /` returns the message "Zoom Team Chat Bot is running!", and `POST /webhook` passes requests to `handleWebhook`. Request bodies go through the `express.json()` and `express.urlencoded({ extended: true })` middleware, and `require('dotenv').config()` runs at the top of the file.

```javascript
const PORT = process.env.PORT || 4000;

app.post('/webhook', handleWebhook);

app.listen(PORT, () => {
  console.log(`Server running on port ${PORT}`);
});
```

The Express file that wires this together is `server.js`.